Crisis helplines, including the ones that Claude may show in a banner or a response, understand that people often feel nervous about reaching out. The feeling is common. Responders won't push you to share more than you're ready to, and you control both the pace and the depth of the conversation. If a starting line helps, a simple one works: "I'm feeling nervous about this call."